The RTMS started webhook from Zoom must be answered with HTTP 200 immediately, before the server does any processing. The Zoom plugin for Claude marks this rule as critical: when the reply is delayed, Zoom retries the webhook, the retry creates a second connection, and that connection kicks out the first. Its example handler sends the status before reading the body:

```javascript
const RTMS_EVENTS = ['meeting.rtms_started', 'webinar.rtms_started', 'session.rtms_started'];

app.post('/webhook', (req, res) => {
  res.status(200).send();  // FIRST!
  
  const { event, payload } = req.body;
  if (RTMS_EVENTS.includes(event)) {
    handleRTMSStarted(payload);
  }
});
```